A QA tester wants to compare what people asked an agent with the tools it then called. The session history he pulls is crowded with status changes and other records, and he filters them out by hand.

The `types[]` query parameter handles this on the Claude API's List Events endpoint for Managed Agents sessions (beta). It is an optional array of event types, and its values match the `type` field on the returned events. For his comparison, he asks for `user.message` and `agent.tool_use`:

```
GET /v1/sessions/{session_id}/events?types[]=user.message&types[]=agent.tool_use
```

Because filter values and `type` values are the same strings, he can look at an unfiltered response, note the types that matter, and reuse them in the filter. Omitting `types[]` returns all event types, which is why his earlier requests brought back everything.